# How to Take a Ticket to Release With Claude Code

These steps follow one change from the issue tracker to the release notes. Swap in your own ticket topic, directory, and version numbers.

**1. Connect the issue tracker.** For Claude Code to find a ticket and open a pull request from it, the tracker has to be added as a claude.ai connector or as an MCP server. Do this before step 2.

**2. Ask for the pull request.**

```text
find the ticket about the login timeout in our issue tracker and open a PR that implements it
```

**3. Check the change in the running app.** Run the `/verify` command, which checks a finished change against the running app.

**4. Delegate a security pass.** Claude Code can hand the review to a subagent and bring back its findings:

```text
use a subagent to review src/api/ for security issues and report what it finds
```

**5. Clear any merge conflicts.** Ask for an explanation along with the resolution, so you can see which parts of each side survived:

```text
resolve the merge conflicts in this branch and explain what you kept from each side
```

**6. Commit follow-up edits.** Claude Code can generate the message: `commit these changes with a message that summarizes what I did`.

**7. Draft the release notes.** Name the two versions to compare and the grouping you want:

```text
compare v2.3.0 to v2.4.0 and draft release notes grouped by feature, fix, and breaking change
```

If the repository has no CI yet, a plain prompt covers that as well: `write a GitHub Actions workflow that runs the tests and deploys to staging on every push to main`.